Guessing at URLs has not worked for the developer of a parking-permit help bot, who needs the exact address identifying their Idira token issuer before Claude Platform can trust it.

For Workload Identity Federation with Idira Secure Workload Access (SWA), that issuer URL comes from the Secrets Manager API. Request the trust domain, substituting your tenant subdomain for `acme` and your trust domain name for `prod.example.com`, with `TOKEN` holding a Secrets Manager access token:

```bash
curl -sS "https://acme.secretsmgr.cyberark.cloud/api/swa/trust-domains/prod.example.com" \
  -H "Authorization: Token token=\"$TOKEN\"" \
  -H "Accept: application/x.secretsmgr.v2+json"
```

Look up `jwt.discovery_endpoints.oidc_discovery_url` in the reply. Cut the trailing `/.well-known/openid-configuration` off that value, and what remains is the issuer URL to register as the Claude federation issuer.